**Example documents and uncertainty flags for better drafts**

Two practices improve a design-doc draft from Claude Cowork. Adding an example to match means dropping a document you like into the working folder, the folder Claude reads from; Claude then matches its structure and voice. Asking Claude to flag uncertainty means adding "flag anything you're not confident about" to the prompt, which shows you where to look first when you review the draft.